A Python service calling Claude Models on Google Cloud (Anthropic managed) can build its beta client with no credential argument, provided `ANTHROPIC_GOOGLE_CLOUD_WORKSPACE_ID` (or a base URL) is set:

```python
from anthropic import AnthropicGoogleCloud

client = AnthropicGoogleCloud()
```

The Google access token comes from the environment. That may be a service account attached to the Google Cloud workload, a key file at the path in `GOOGLE_APPLICATION_CREDENTIALS`, a developer's `gcloud auth application-default login`, an impersonated service account, or Google's Workload Identity Federation. All five routes run through one mechanism, Application Default Credentials. Grant the resulting identity `roles/claude.user` on the project so it may make calls.